**`user_location` in the `web_search` config**

`user_location` gives an approximate user location that web search uses to localize results. It belongs to the `web_search` tool config of the Anthropic Terraform provider's `anthropic_beta_bedrock_agent` resource, which manages a Managed Agents agent on Amazon Bedrock. Its four fields are optional strings: `city` is a city name, `country` is a two-letter uppercase ISO 3166-1 code, `region` is a region or state name, and `timezone` is an IANA timezone identifier such as "America/Los_Angeles".

```terraform
user_location = {
  city     = "Los Angeles"
  country  = "US"
  region   = "California"
  timezone = "America/Los_Angeles"
}
```